# Decision guide: do these Claude Code 2.1.333 changes affect you?

Five changes in Claude Code 2.1.333 each apply under a specific condition. Find the conditions that match your work.

**If you pass tool lists on the command line,** check their form. `--allowedTools` and `--tools` now halt the launch on some lists supplied as several values. Put the whole list in one value, as in `--allowedTools "Read,Edit,Write"`.

**If your sessions go through compaction,** expect less to return afterwards. Uploaded files, downloads and saved tool results are not re-attached any more. Claude is able to read them again when it needs them.

**If you upload assets with the Artifact tool,** the limit per file rose from 20 MiB to 32 MiB. A file between those two sizes is now within the limit.

**If you work in a very large git repository,** the wait that Bash commands spend on the Bash edit diff was improved. Claude Code gives up on the diff in that repository for the session after 8 tries have failed with no quick success.

**If you are on a Team or Enterprise plan and run `/team-onboarding`,** note which login the session uses. The command offers team sharing only when the session is on your claude.ai login.

Of the five, the tool-list change is the one that can stop Claude Code from starting, so launch scripts that use either flag are the place to apply the single-value form.